**The survey build in the Claude Code Migration Kit**

Anthropic's Claude Code Migration Kit (GitHub repository anthropics/code-migration-kit-with-claude-code) collects prompts, templates and scripts for large-scale language migrations with Claude Code. Its prompt `prompts/05-survey-build.md` covers Step 4, which begins once the translation queue is empty. The prerequisite is a Step 3 queue at zero, as reported by `queue_runner.mjs status`. If Step 4 has dissolved into Step 3 as the kit's README describes, the prompt is skipped entirely, since the cheap referee has already run inside the loop.

A survey build is one scripted run of the project's build command over everything. The prompt tells Claude to use a workflow, run that build once, and parse the diagnostics into a machine queue. The queue is a TSV that holds the file, module, error code and message for each error. It is sliced by module and ordered from the leaves to the root of the dependency map. In the prompt's words, "The error list is the queue; nobody re-derives it by judgment."

Claude then fans out fixers, the workers that write patches, across the module slices. Fixers have no compiler access. Each patch is written from two inputs only: the error text and the source code.

Rebuilding belongs to a single process. The daemon that owns the build is the only thing that reruns the survey build, and it does so once per round to produce the next queue. Rounds of building, queuing and fixing repeat until the error count is zero.